For a kiosk in a community theater's rehearsal room, a volunteer programmer wants an on-screen label that tells the director what the Zoom recording is doing at any moment. He needs the list of states that the label has to cover.

The Windows local-recording guide in the partner-built Zoom plugin, part of Anthropic's knowledge-work-plugins repository, lists five values for the Zoom Meeting SDK's `RecordingStatus` enum: started, stopped, disk full error, paused, and connecting to the recording service.

```cpp
enum RecordingStatus {
    Recording_Start,       // Recording started
    Recording_Stop,        // Recording stopped
    Recording_DiskFull,    // Disk full error
    Recording_Pause,       // Recording paused
    Recording_Connecting   // Connecting to recording service
};
```

Changes in local recording status reach the app through `onRecordingStatus(ZOOMSDK::RecordingStatus status)`, a callback on the `IMeetingRecordingCtrlEvent` listener. He can map each of the five values to a line of text there.